`### Floor layout - <site>` is the heading under which Anthropic's claude-for-manufacturing plugin stores a plant's floor layout. It is a section of the `## Plant context` block; there is one per site, and it comes after the profile's other sections. For a site named Fairview the heading reads:

```
### Floor layout - Fairview
```

A layout section contains no rate value and no email address, which is why the plant setup page accepts it.